The stopwatch looks convincing: a school's quiz-feedback tool on the Claude API finished sooner once its developer changed a setting, timed beside the old setup in the same run. The project has no eval, meaning nothing tests whether the feedback is still as good.

That result is a direction, not a win. A latency change counts as a win only when an eval shows that quality held and a measurement shows that the wait fell on this workload. No change is safe for answer quality unchecked, and this includes caching, streaming and limits, as well as changes that add no cost.

Shipping the change anyway is the developer's decision. If he does, the label "quality not checked" travels with the diff, the report and any commit message. `/claude-api latency-optimize` applies that label and lists first the options least likely to change the answers.